Resources that already exist on Claude Platform can be imported into one of the platform's integrations. A developer planning such an import should check which credentials each kind of resource needs, because the requirement differs by kind, and should check how each resource behaves under the tool. The integration in question is Terraform, which Claude Platform documents together with its SDKs.